Only `section_markdown` is returned when Claude finishes shortening a part of a clinical trial forecast report. Within that output, the heading must be the original one and heading levels must not change. Bracket citations stay, and each `![…](figures/…)` figure line that survives the cut has to be reproduced exactly. These output requirements are written in `clinical-trial-forecast/prompts/condense_part.md`, a template of the Clinical Trial Forecast skill in Anthropic's anthropics/life-sciences repository.